**We picked the lighter-touch supervision style in the legal-clinic plugin. I assume that means students can mark cases closed at semester end without waiting for me, the professor?**

No. The `/semester-handoff` skill in Anthropic's claude-for-legal repository requires the professor's sign-off on every case-closing memo before the case is marked closed in the handoff document. The rule applies whichever supervision style the clinic chose: formal review queue, configurable flags or lighter-touch.

Lighter-touch does relax the handling of ordinary handoff memos, which carry the standard AI-assisted label and get reviewed through the clinic's existing structure. Closure is the exception, and the skill says so for that style directly: "Case-closing memos still route to the professor before closure."